**A small quality risk to check before saving on research**

Slightly lower scores on web research and workflow evaluations were the downside Anthropic measured when it told Claude Opus 5.6 to narrow its lookups. The upside in the same testing was less unnecessary research and a 10–33 percent lower cost on document and research tasks. Both results came from the research-focusing text ("Keep each tool output small...") that non-coding applications can put at the start of the system prompt. Since results can move either way, verify quality against your own workload.